Marek, a contractor building a note-taking program for a law office's Zoom calls, needs to know how to start up Zoom's library on his Linux server and how to shut it down when a call is over.

The C++ example in the Zoom plugin's Meeting SDK Bot (Linux) guide fills an `InitParam` with the web domain, the language and a logging switch, then passes it to `InitSDK`. Any result other than `SDKERR_SUCCESS` ends the program, so authentication and joining are never attempted after a failed start.

```cpp
InitParam initParam;
initParam.strWebDomain = "https://zoom.us";
initParam.emLanguageID = LANGUAGE_English;
initParam.enableLogByDefault = true;

SDKError err = InitSDK(initParam);
if (err != SDKERR_SUCCESS) {
    cerr << "InitSDK failed: " << err << endl;
    return 1;
}
```

At shutdown the example cleans up the bot object first and the SDK second:

```cpp
bot.cleanup();
CleanUPSDK();
```